An architect types "Also, can you list the window suppliers?" while an energy simulation is still going. Claude had ended its turn earlier, and the developer of this building design assistant is unsure whether to hold the question back.

The simulation runs through async tools on the Claude Messages API, so its call was answered with `status: "running"`. If no result is ready, send the user's message as usual, and the call stays running. If a result is ready, put it before the user's text in the same message:

```json
{
  "role": "user",
  "content": [
    {"type": "tool_result", "tool_use_id": "toolu_04", "content": "Job 9 has finished. The design passes."},
    {"type": "text", "text": "Also, can you list the window suppliers?"}
  ]
}
```

Claude Haiku 5.5 is the exception. There, send the ready result in a request of its own and the user's text after Claude's response.